The head of card operations at a payments firm watches purchases pour in faster than his analysts can review them, while the people committing fraud keep changing their methods. He wants to know whether an AI model can keep up with live volume.

Anthropic's financial services guide to building autonomous AI agents says that real-time transaction monitoring uses Claude in Bedrock to process millions of transactions per second with sub-100ms response times. Those figures are the guide's own claim.

The architecture it describes has two parts working together: Bedrock's streaming inference and Amazon Kinesis Data Streams. In combination, they analyze transaction patterns, merchant profiles and customer behavior instantly. The guide offers this design as an answer to the problem he has, which it describes as analyzing millions of transactions in real time while fraudsters constantly evolve their tactics.